**`GET /anthropic/v1/memory_stores/{memory_store_id}` (Amazon Bedrock, beta)**

`GET /anthropic/v1/memory_stores/{memory_store_id}` is the beta endpoint that retrieves a Managed Agents memory store on Amazon Bedrock. A memory store is a named container for agent memories. The request uses the GET method, and the placeholder at the end of the path is replaced by the ID of the store to be read. The endpoint's name is Retrieve a Memory Store.

```
GET /anthropic/v1/memory_stores/{memory_store_id}
```